**I'm new to estimating with the claude-for-manufacturing plugin. What do I have to say about raw material in a geometry estimate, and where do I note that the bar is a tight fit?**

Raw material goes in the Stock block. Two fields are required: `material`, written as the drawing states it, and `source_ref`. Three more are marked "Degrades" and may be null: `form` (bar, plate, round, casting), `size` (with units) and `fit_check`.

The tight fit belongs in `fit_check`. That object holds `part_envelope`, `cleanup_allowance` (with its unit and where it came from), a boolean `fits`, and `flag`, a string or null that says what does not fit, or what fits only without cleanup.